**A mock server that expects too few calls**

While writing tests for a library chatbot, a developer stubs the network with one canned reply. The bot uses the Claude Messages API and has a single tool that checks whether a book is on the shelf. The developer assumed that one patron question with one lookup equals one HTTP exchange, and wants a reference before fixing the stub.

Anthropic's thinking example "Reading the requests of a Messages API tool loop" supplies that reference. In it, one tool call involves two requests and two responses, and the example follows them field by field. A stub modeled on that loop therefore holds two canned responses and expects two requests for the shelf check. The field-by-field walkthrough also gives the developer something to compare with the library bot's own traffic when filling in the test fixtures.